A help desk technician gets a ticket from Jane, who is unsure whether she was ever added to the company's Anthropic organization. His usual method is to download every member and search the output for her address.

One filtered request replaces that. The Claude API's beta List Users endpoint, `GET /v1/organizations/users`, has an optional `email` query parameter that filters the organization's members by user email.

```bash
curl "https://api.anthropic.com/v1/organizations/users?email=user@example.com" \
    -H 'anthropic-version: 2026-10-21' \
    -H "Authorization: Bearer $ANTHROPIC_API_KEY"
```

The value must be in email format, so the technician supplies Jane's address and not just her first name. The response's `data` array holds user objects, each with a `role` and an `added_at` time, which tell him what role a matching member holds and when they joined.